An office manager needs to ask a repair firm about a broken printer. He would hand the call to software, but he wants to see what it intends to do before anything is dialled, and he wants to hear how it went.

The Popcorn plugin, listed in the Claude marketplace, puts an approval step before the call. Its listing lays out the order. First, he tells Claude who to call and what he needs. Next, he approves the plan. His Popcorn Assistant, which is the part that makes the call, then phones from his own number or from what the listing calls a "secret line". When the call is done, he gets a summary.